**How to launch a web service with Render's official MCP server**

Render's official MCP server lets an AI app or agent manage Render infrastructure through natural language, by calling named tools. The steps below describe one sensible order for bringing up a new service, with the tools whose names match each step.

1. **Choose the workspace.** The server confines all of its actions to a workspace that you pick, so settle this first. The related tools are `list_workspaces`, `select_workspace` and `get_selected_workspace`.

2. **See what already exists.** The tools `list_services` and `get_service` cover looking up services before you add another.

3. **Create the service.** The server can create and deploy three kinds of thing: web services, static sites and cron jobs. For a web service the tool is `create_web_service`. The other two kinds have `create_static_site` and `create_cron_job`, and later changes to them have `update_static_site` and `update_cron_job`.

4. **Adjust the configuration.** Environment variables can be changed through `update_environment_variables`. The server is also able to update compute plans.

5. **Deploy and check the outcome.** Deploys can be both started and inspected. The tool for starting one is `trigger_deploy`, while `list_deploys` and `get_deploy` are for inspection.

In practice you write each step as a plain request, such as "Create a web service in the workspace I selected, then show me its deploys," and the AI app works with the server's tools to carry it out.